The Rate limits page in the Claude Console, at platform.claude.com/spending/rate-limits, shows the web search rate limit that applies to your organization. This is the limit for Claude's web search tool. The same page is the starting point for getting more capacity: you contact sales from it to ask for a higher limit.